**Decision guide: choosing a channel endpoint in the Zoom Team Chat API**

These choices draw on the endpoint inventory in the Zoom plugin's Team Chat reference, which files channel operations under two tags, Chat Channels and Chat Channels (Account-level).

**You need to find channels.** For one user's channels, call `GET /chat/users/{userId}/channels` (`getChannels`). For the account's public channels, call `GET /chat/channels` (`getAccountChannels`). To search a user's or an account's channels, call `POST /chat/channels/search` (`searchChannels`). The last two are account-level endpoints.

**You need a new channel.** Send POST to `/chat/users/{userId}/channels` (`createChannel`).

**You need to read, change or delete one channel.** Two paths accept GET, PATCH and DELETE. The Chat Channels path, `/chat/channels/{channelId}`, gives `getUserLevelChannel`, `updateUserLevelChannel` and `deleteUserLevelChannel`. The account-level path, `/chat/users/{userId}/channels/{channelId}`, gives `getChannel`, `updateChannel` and `deleteChannel`.

**You need to delete several channels.** DELETE on `/chat/users/{userId}/channels` is the account-level batch operation `batchDeleteChannelsAccountLevel`.

**You need to change who administers a channel.** Use the account-level path `/chat/users/{userId}/channels/{channelId}/admins`. POST promotes channel members to administrators (`promoteChannelMembersAsAdmin`), DELETE batch demotes administrators (`batchDemoteChannelAdministrators`), and GET shows the current list (`listChannelAdministrators`).

**You need a channel's retention policy.** The account-level path is `/chat/channels/{channelId}/retention`. GET reads the policy (`getChannelRetention`) and PATCH updates it (`updateChannelRetention`).